**Triggers of the prompt-injection misread on Claude Sonnet 5.5**

The prompt-injection misread is Claude Sonnet 5.5 treating legitimate text as malicious instructions planted in a tool result. Three harness patterns can cause it: a token countdown added after every tool result, user messages sent partway through a multistep turn, and instructions or context added after the tool results on every step. All three put text right after tool results. An occasional one-turn reminder shows up far less often, and if one does provoke the reaction, send it less often.